Installing with the Helm chart does not require a tunnel made by hand beforehand, because the chart's setup hook can create one during install. Developers who want the tunnel ready in advance can use the Claude Console or the API. Each of these routes produces an MCP tunnel on Claude Platform, the research preview that connects a workspace to private Model Context Protocol servers.